Claude Models on Google Cloud comes in two variants, labeled Google managed and Anthropic managed, and Claude Haiku 5.5 is available on both. The model ID is `claude-haiku-5-5` for each variant, matching the ID used on the Claude API. Together they account for two of the seven platforms that support Claude Haiku 5.5, next to the Claude API, Microsoft Foundry, and three AWS offerings.